**Was my account access revoked? Sudden 401 from the Ruby gem**

*No code changes, no API key involved. I use `ant auth login`, and `anthropic` gem 2.22.0 just started returning 401 on Claude API calls. I'm worried the login got invalidated.*

Look at the `expires` time first:

```bash
ant auth status
```

If that time has passed, it explains the 401. Through at least version 2.22.0, the Ruby gem reads an `ant auth login` sign-in but never renews it, so calls fail once `expires` goes by. The sign-in itself is still good, and there's no need to move to an API key. Renew it with:

```bash
ant models list
```

When working inside Claude Code, type `! ant models list` at the prompt yourself, because a run inside the Bash sandbox can't save the new token.